Amara builds lesson-planning software in which one agent directs several others. During demos her screen stays blank until everything finishes, every agent works equally hard whatever its job, and small edits to an agent feel slow.

The Claude Cookbook recipe "Multiagent: watch a curriculum team work in real time" (July 2026) addresses these points with Claude Managed Agents. Per-thread event deltas stream a coordinator and its subagents live, so she can show each agent's progress as it happens. `initial_events` seeds the session with starting events. Model effort can be set per agent, so the coordinator and each subagent need not share one setting. Agents can also be updated without the version round trip. Since the recipe's own example is a curriculum team, it is close to her product.